**I reloaded my VS Code window in the middle of a Claude Code worktree session. Will the conversation come back in the worktree, or in my main folder?**

It comes back in the worktree, on two conditions. The Claude Code VS Code extension resumes a conversation in its worktree if Claude Code created that worktree under `.claude/worktrees/` and the directory still exists. This holds whether you reopen the conversation yourself or the extension reopens it for you after a window reload. A git worktree is a separate working directory with its own files and branch. If you would rather have that directory open in a new VS Code window, find the worktree banner in the chat panel and click its **Open** or **Open worktree** button.